A real-estate analytics team has uploaded a listings table through the Files API and holds its ID. They want the table to be in place when their agent begins work, without sending its contents in a message.

Claude Managed Agents (beta) lets them mount the file, meaning place it in the session's sandbox, at creation time. The file is described by an entry in the `resources` array, spelled `Resources` in the C# and Go SDKs. In Python, with `file` being the upload result:

```python
session = client.beta.sessions.create(
    agent=agent.id,
    environment_id=environment.id,
    resources=[
        {
            "type": "file",
            "file_id": file.id,
            "mount_path": "/data.csv",
        },
    ],
)
```

Here `type` marks the entry as a file, `file_id` identifies the upload, and the optional `mount_path` sets its location under the uploads directory. This entry puts the table at `/mnt/session/uploads/data.csv`.